A new KMS key for an Amazon S3 customer-owned storage bucket in Enterprise Frontier Safeguards (beta) is supported when you created the IAM roles with your own tooling. Follow five steps:

1. Delete the External Storage for the bucket.
2. Let every role except `media-erasure` use the new key.
3. In the new key's policy, let Amazon S3 call `kms:GenerateDataKey`.
4. Set the bucket's default encryption to the new key, named by its key ARN.
5. Register the bucket again and activate it.

Anthropic's CloudFormation template and Terraform file have no supported way to use another key.